**Decision guide: matching a problem to a topic in "How to Roadmap with Decisions Rather Than Dates"**

Will Larson, Imprint's CTO, is the featured speaker in this on-demand claude.com webinar, one session of the Guest Lecture: Leadership in Engineering series. Speakers in that series give their own views, which are not Anthropic's. The webinar lists four learning topics, and each one can be matched to a question that an engineering leader might ask.

**Is work passing through too many hands?** The relevant topic is empowering small teams. The webinar covers using AI discovery to reduce handoffs.

**Is work waiting for sign-off from other functions?** Look to the topic on cross-functional approval gates. The session covers keeping those gates to a minimum through "clear automatable interfaces," and it illustrates the idea with an internal harness that resolves Linear issues automatically.

**Are decisions sitting open?** Two techniques apply: rapid prototyping and feature flagging, the practice of controlling a feature with an on/off switch. Larson's session covers using them to eliminate most open decisions.

**Have those tools fallen short?** The last topic is "Escalating quickly where the above tools don't suffice." Escalation carries a condition that the other three topics lack: it is for the cases that AI discovery, automatable interfaces, prototyping and feature flagging are not enough to handle, and in those cases it is meant to happen fast.